A Verification Portal link created through the Claude API's Create Action URL endpoint does not work forever. The response states the moment at which it stops, written as an RFC 3339 date-time string such as `2026-03-15T10:15:00Z`. To learn how long a link remains usable, a developer reads this value from the `expires_at` field of the returned `UserProfileActionURL` object.